**Delegating tasks and engineering work through AWS Marketplace**

Engineers handling refactors, debugging, test coverage, or legacy code in any IDE or terminal are the audience Anthropic names for Claude Code. Employees who want to delegate research and on-brand deliverables are pointed to Claude Cowork, where Claude shows its work and the person keeps the review, the edits, and the decision about what ships. Anthropic presents both products as part of Claude Enterprise in AWS Marketplace, its employee apps offering billed through AWS Marketplace.